A film festival's programming tool will have Claude read press kits and summarize audience-vote data. Sketching a small storage wrapper, the developer has written only "put" and "get" and suspects the design is incomplete.

The Files API has four kinds of operations to map against:

- **Upload** places a press kit in Anthropic's secure storage and returns a unique `file_id`.
- **Reference** uses that `file_id` in a Messages request so the content is not sent again.
- **Download** fetches files that skills or the code execution tool created, such as a chart of the votes.
- **Manage** covers list, retrieve and delete.

The sketch's "get" needs rethinking, because download applies only to generated files and an uploaded press kit cannot be pulled back. Delete deserves a place in the wrapper as well: a stored file is retained until it is explicitly deleted or reaches its configured expiration.